**Did giving Claude access to internal systems change how much Workato's own staff used it?**

Substantially. After Workato connected Claude to its internal business systems through MCP servers, which give Claude access to business data, employee adoption of Claude rose by more than 700%, according to Anthropic's case study on the company. The headline figure on that case study states the result as a 7x increase in employee adoption after deploying MCP servers. Usage spiked dramatically once Workato activated MCP servers for Gong, Salesforce and its internal data systems. The case study describes Workato as having become one of its own most enthusiastic adopters.